**Sampling messages in the Model Context Protocol**

In the Model Context Protocol (MCP), sampling is the exchange built around the `sampling/createMessage` request, which the client answers with a message generated by a language model. The 2026-07-28 schema represents each turn of that conversation as a `SamplingMessage`, a description of a message issued to or received from an LLM API.

```ts
interface SamplingMessage {
  role: Role;
  content: SamplingMessageContentBlock | SamplingMessageContentBlock[];
  _meta?: MetaObject;
}
```

Two of the three fields are mandatory: `role`, of type `Role`, and `content`. The third, `_meta`, is an optional `MetaObject`.

The `content` field has two legal shapes, a lone content block or an array of blocks. A plain question needs only the first:

```json
{
  "role": "user",
  "content": {
    "type": "text",
    "text": "What is the capital of France?"
  }
}
```

Each block is a `SamplingMessageContentBlock`, a union with five members: `TextContent`, `ImageContent`, `AudioContent`, `ToolUseContent` and `ToolResultContent`. The first three carry text, images and audio. The last two carry the assistant's request to call a tool and the outcome handed back to it.

These types have a deprecation notice attached. `SamplingMessage`, `SamplingMessageContentBlock`, `ToolUseContent` and `ToolResultContent`, together with `ToolChoice` (the type that governs tool selection in sampling requests), are deprecated as of protocol version 2026-07-28 under SEP-2577. Deprecated does not mean removed: all five remain in the specification for at least twelve months.